**Q: I'm new to this idea of AI agents as customers. Does Magnific really want agents to pay it directly?**

Yes, that is the stated goal of Nacho Marcos, Head of Enterprise Platform and Monetization at Magnific, the AI creative platform. "Agents arrive with a brief and a budget," he said. "We want Magnific to be among the first creative platforms they pay for directly, with a plan ready for whoever comes back every day." He was describing an ambition, not a launched feature. It connects to Magnific's work with Stripe to add agentic payments to its MCP server through the Machine Payments Protocol, an open standard that Stripe co-authored so agents can pay for services themselves.